**Finding out which members used a skill**

*First time with the Claude analytics API here. I get a total of users for each skill, but nothing that says who they were. How do I get per-person rows?*

Group the request by user. Get Skill Usage (`GET /v1/organizations/analytics/skills`) adds the `user_id` field to rows only when the request grouped by that dimension:

```
group_by[]=user_id
```

The value is a tagged user identifier, meaning an id with a prefix, such as `user_...`. On requests that don't group by `user_id`, the field is not present, which is why you haven't seen it. Your organization must be on a Claude Enterprise plan, and your API key needs the `read:analytics` scope.